**Questions and answers: organization webhooks on Claude Platform**

*What do I get by registering an endpoint?*
Anthropic gets a URL to notify when something happens to your organization, for example when an encryption key stops working. You register and maintain that URL through the Admin API at `/v1/organizations/webhooks`. For some event types, the Claude Console can do it too.

*Is the feature generally available?*
No. It is in beta on the Claude API, and its beta header is `webhooks-2026-10-07`.

*Does every organization have it?*
It has to be turned on, and requests come back `404` when it isn't. Three cases are checked in order, and the first match wins. HIPAA readiness rules the feature out. Failing that, eligibility for customer-managed encryption keys includes it. Everyone else asks their Anthropic account team for access, even an organization that has only customer-owned storage.

*How do I choose what the endpoint receives?*
Name the event types in `enabled_events` when you create or update the endpoint. Encryption key events report that your key management service keeps refusing a customer-managed key, or that the key works again. Customer-owned storage events report that a bucket failed Anthropic's daily check, or passed it again. User profile events concern restrictions and bans that start or end.

*Will user profile events reach my endpoint?*
No, because their delivery isn't live and Anthropic doesn't send them. The two types are defined: `user_profile.enforcement_action_opened` marks Anthropic opening an enforcement action on a profile, and `user_profile.enforcement_action_resolved` marks its end, either because Anthropic resolved it or because its `expires_at` time passed. Registering an endpoint for them is allowed, and so is building a handler against their event format.